**Artifact tool improvements in Claude Code 2.1.275**

The Artifact tool, which Claude uses to publish and read artifact pages, was revised in several ways in Claude Code 2.1.275. Its publish and read results now say who can open the page and what the owner's Share menu offers. Its guidance was improved so that Claude updates a shared artifact in place when the user was given edit access, instead of publishing a separate copy. On a first publish, the tool asks for a one-word tab icon instead of an emoji favicon.